Calling `client.messages.parse` in the Anthropic Python SDK sends a structured outputs request, meaning that Claude's reply follows a JSON schema. The method receives the model ID, a `max_tokens` value, the messages, and a Pydantic `BaseModel` class that describes the response body. The parsed result is then available on `response.parsed_output`.

```python
from pydantic import BaseModel

client = Anthropic()


class APIResponse(BaseModel):
    status: str


response = client.messages.parse(
    model="claude-opus-5-6",
    max_tokens=1024,
    output_format=APIResponse,
    messages=[
        {
            "role": "user",
            "content": "Write an API response: request req_2abc3def has an invalid email.",
        }
    ],
)

print(response.parsed_output)
```